**The 200-entry limit on a Claude Tag Bundle's Plugin list**

At most 200 distinct entries are allowed in `plugin_ids` whenever a request adds a Plugin to a Claude Tag Bundle through the Claude API's beta Update Bundle Plugins method. The count covers the whole list being sent, including entries the Bundle held before. A request that adds something and goes past 200 distinct entries fails with status 400, and the response body gives `plugin_limit_exceeded` in `error.details.error_code`.